**How much should I write in the lessons part of `/matter-close`? Is "resolved favorably" enough?**

Aim for two or three sentences, and make them candid. The matter-close skill in Anthropic's litigation-legal plugin asks what the team got right, what it misjudged, and whether intake should have flagged anything earlier. It stresses honesty because this is the part that future counsel will reread. Your phrase happens to be its example of the weaker entry: the skill says "Misjudged likelihood — plaintiff firm was more aggressive than expected" is worth more than "resolved favorably."